**Read the stream to its end to get the token**

The token needed to continue a paused Claude stream comes after the content events, just before `message_stop`. A handler that only processes block events never sees it. This Python handles one parsed event from a Resumable Messages (beta) stream:

```python
if event["type"] == "message_delta":
    resumption = event["delta"]["stop_details"].get("resumption") or {}
    if resumption.get("type") == "available":
        token = resumption["token"]
```

The stop reason, `max_tokens` for instance, sits next to `stop_details` in the same `delta`. The event carrying both is `message_delta`.